# Turning a one-time Outlook meeting into a repeating one

"Make this weekly through the end of June" works when the person asking is the organizer and has the meeting open for editing, whether it is a whole series, a saved meeting, or an invite just started. Before any change, Claude shows the time zone, time, dates, and pattern, and holds until permission is given. Clicking Save or Send in Outlook remains the user's step, and nothing is stored or delivered before it. All-day events are excluded. This is recurrence in Claude for Outlook, for Pro, Max, Team, Enterprise, and third-party platform users, not Free.